**Q: My notes say Claude's Files API is a beta feature and needs the `files-api-2025-04-14` header. Is that still how I call it from Python?**

Those notes are outdated. The Files API has left beta, so the current approach in the Anthropic Python SDK is to call `client.files` and send no beta header at all. This requires SDK version 0.124.0 or later, so check your installed version first and upgrade if it is older.

```python
import anthropic
from pathlib import Path

client = anthropic.Anthropic()
uploaded = client.files.upload(file=Path("report.pdf"))
```

Older code that still sends `files-api-2025-04-14` can be migrated off that header. New code should start with `client.files` directly.